An IT administrator supporting the legal department has just hooked up Slack. The lawyers want their AI governance assistant to notice the new connection without repeating all the setup questions.

The cold-start-interview skill in the ai-governance-legal plugin, from Anthropic's claude-for-legal repository, has a flag for this:

```
/ai-governance-legal:cold-start-interview --check-integrations
```

The `--check-integrations` flag re-scans the available MCP connectors, the links between the plugin and outside tools. It then refreshes the `## Available integrations` table in the practice profile, `~/.claude/plugins/config/claude-for-legal/ai-governance-legal/CLAUDE.md`, without re-running the full interview. It is meant for use after setting up a new connector, such as Slack, document storage or scheduled-tasks. The same command would apply if the administrator later added document storage.